A web agency runs an agent that updates client sites and opens pull requests, driven by prompts written for Claude Sonnet 4.6. The owner has blocked out two weeks to rewrite every prompt before trying the newer model.

A full rewrite is unlikely to be the starting point. Claude Sonnet 5 performs well out of the box on existing Claude Sonnet 4.6 prompts, and it has particular strengths in coding and agentic tasks, which is what this agent does.

The time is better spent on behaviors that often need tuning. Response length on Claude Sonnet 5 follows task complexity, so pull request descriptions may need a verbosity instruction. The effort parameter defaults to `high`, with `xhigh` recommended for the hardest coding and agentic tasks. Adaptive thinking is now on by default and counts toward `max_tokens`, so that limit deserves a recheck.